An organization owner in Claude for Government who lacks an administrator role in Microsoft Entra needs a colleague's help to set up the Microsoft 365 connector for Claude Desktop. Registering the application and approving Microsoft Graph permissions tenant-wide takes a person who is a **Global Administrator**, **Application Administrator**, or **Cloud Application Administrator** in the Entra tenant. The owner sends that person the registration steps and the planned permissions, then completes the Config page form after receiving the two IDs and the tenant's Microsoft cloud.